Enterprise Frontier Safeguards (EFS), when offered to a company's customers, sorts its platforms into three tiers of model coverage. The feature places customers' safety data in a bucket held by the company or the customer, and it is in beta on the Messages API. Claude Platform on AWS lists "All models". The Claude API and Claude Models on Google Cloud (Anthropic managed) name 16 models. Amazon Bedrock (bedrock-runtime) and Claude Models on Google Cloud (Google managed) name just Claude Fable 5.2, Claude Fable 5.1 and Claude Fable 5.